**The four execution states of a Managed Agents thread on Amazon Bedrock**

A thread in a Claude Managed Agents session on Amazon Bedrock (beta) is reported as `"running"`, `"idle"`, `"rescheduling"` or `"terminated"`. Code that branches on a thread's current execution state should handle those four strings. The value is found in the `status` field of the session thread object, which Archive Session Thread returns, for example:

```json
{
  "status": "idle",
  "type": "session_thread"
}
```